**Q: I administer Claude Code for a company. What stops a developer from installing a mod that overrides our permission deny rules?**

Anthropic provides a built-in mod named `sec-default` for this. Mods are small TypeScript functions that run before, after, or instead of Claude Code's actions, and `sec-default` loads first. Anthropic describes it as designed to stop mods that users install from doing risky things, and it names overriding your permission deny rules as an example. The conditions matter: `sec-default` loads first on Team and Enterprise plans, and on any machine with managed settings. Separately, Anthropic warns that mods aren't sandboxed and should be installed only from sources you trust.